Suppose a product built on Claude Platform on AWS keeps one workspace per customer and needs each AWS identity and access management (IAM) principal confined to a single customer's workspace. Policies written against a workspace's Amazon Resource Name, or ARN, can do this, since they allow or refuse access to the workspace that they name. The request itself states which workspace it is for through a header called `anthropic-workspace-id`.